# Decision guide: skills repository or channel memory in Claude Tag

Claude Tag can keep what it learns in two places. The skills repository is a git repository of plugins, each bundling skills, which are instructions for using a tool or following a process. Channel memory is the place for what concerns one channel.

Reach decides the choice. Skills in the repository reach every channel under the scope they are attached to, so whatever goes into a skill travels to all of those channels.

**Would another team get the same use from it?** Put it in the skills repository. This covers:

- How to call a specific API correctly
- A runbook that any team would reuse
- Gotchas tied to a tool, such as auth headers, pagination and rate limits

**Is it true only of this channel or team?** Use channel memory. This covers:

- The output format the channel prefers
- A one-off decision the channel made
- Who owns what in the team

A few cases show the split:

| What came up in a thread | Where it goes |
| :- | :- |
| An endpoint returns paginated results | Skills repository |
| The channel wants answers as short bullet lists | Channel memory |
| The incident-response steps changed for everyone | Skills repository |
| One engineer owns the team's billing service | Channel memory |

Claude won't open pull requests against the skills repository unprompted. When a lesson belongs there, ask in the channel:

```text
@Claude that worked. Open a PR to the skills repo so the Datadog skill includes that query pattern.
```